**`types.py` in the `shopping_agent` package**

`types.py` defines the data types of the shopping agent core in Anthropic's anthropics/commerce-agents repository: products, cart, orders, policies, disclosures, `ShoppingSessionContext` and `ShoppingSessionState`. Products can be described as a family record with variants, using these fields:

```
family record:  options, variants
variant:        option_values, variant_of
```

The file `docs/backends.md` covers mapping a catalog that has options and variants onto `Product`.